Ski season ended, and a resort's developer removed the claude.ai project that the mountain operations team had used all winter. A daily snow-conditions write-up that Claude produced on a timer carried on regardless.

That write-up is a scheduled task. The developer had called the Compliance API's Delete project endpoint, which Claude Enterprise organizations use with the `delete:compliance_user_data` scope. For a project in the new projects experience, the delete ends some of the project's scheduled tasks, while others can keep running. A successful delete therefore does not prove that all recurring work has stopped.

The fix lies with the task's owner, who can delete it in claude.ai. The resort's end-of-season checklist now asks each task owner to remove their scheduled tasks there, in addition to the API call that deletes the project.